**Keeping teammates and CI on the same agent resources**

For teammates and CI to update the same Claude Managed Agents resources, a project should commit the lockfile holding the IDs that `ant apply` records. So advises the README of the sentry-autofix quickstart, even though that quickstart leaves the file ignored. The reason for the difference is ownership: the IDs belong to the organization of whoever ran the setup. The file in question is `claude-lock.json`.